Claude for Financial Advisors, Anthropic's plugin, lists several portfolio and custodial connectors. Schwab brings custodial data: accounts, balances, positions and their lots, transactions and alerts. Addepar gives governed access to portfolio data and analytics across public and private markets. Envestnet Tamarac provides portfolio and performance reporting, including reconciliation status. Orion Advisor Solutions supplies Orion Connect reporting and Redtail CRM client records. Black Diamond lets advisors spot clients out of tolerance, surface tax loss harvesting opportunities, and generate client reports, tasks and rebalance sessions with their approval.